**Q: This Claude Code plugin lists an MCP server and a language server. Does anything actually launch on my laptop, or are they just config entries?**

Things can launch. When a plugin is enabled, Claude Code connects to the MCP servers it declares and gives Claude the tools those servers provide. A stdio MCP server is a process that Claude Code starts on your machine. Claude Code likewise starts the language servers (LSP servers) that the plugin declares. Both MCP servers and LSP servers run outside the Claude Code sandbox. To see what an MCP server would start or connect to, read the plugin's `.mcp.json` file, which gives each server's command or URL, before you install.